Ask two questions about each certificate and token on a Claude Enterprise MCP tunnel's page. Does any cluster or host use it? Does any Owner (Owner or Primary Owner) recognize it? A yes to either one keeps the item out of the suspect category. Only when both answers are no does the tunnel check in the compromise response treat that certificate or token as unknown.